# Decision guide: resend, wait, or check first in the Claude Tag API

A failed change leaves you with a choice. This guide applies to the Claude Tag API, a beta for Claude Enterprise organizations that manages Claude Tag in Slack. None of its endpoints accepts an `Idempotency-Key`, so the right move depends on what you sent and what came back.

**You were creating a Claude Tag Bundle, and the call timed out or returned `5xx`.** Check first. Creating a Bundle is the only change that is unsafe to send twice, since a second create request makes a second Bundle. Pause briefly, list your Bundles, and look for the one you wanted before you resend. Listing is a `GET`, so it needs a key with the `read:claude_tag` scope; `write:claude_tag` doesn't grant reads.

**You were making any other change.** Resend it. The repeat leaves the resource in the state that the first request produced. If you attach a Bundle a second time, for instance, you get `200` along with the Bundle target (the `btgt_` resource) that already exists.

**The response was `429`.** Wait. Read the `retry-after` header, hold off for that many seconds, and send the request again. This holds for every `429`, including one on a request to set up a channel, where the cause can be Slack's own rate limits.

**The response was a `409` conflict error.** Another caller may have changed the same setting, or the same Bundle's instructions, while your request was running. Consider what a resend would do: requests take no precondition and the last write wins, so your write replaces whatever anyone changed since you read the value.